**Q: I'm new to TRES Finance and keep guessing at the column names for my bulk transaction upload. Is there anything for Claude Code that knows them?**

Yes. The TRES Finance plugin for Claude Code includes a skill called `tres-upload-tx-header-validation`, which gives the exact column header names that the TRES Finance bulk transaction CSV upload requires. You can find the plugin as `tres-finance-plugin` in the anthropics/claude-plugins-community GitHub repository, and the skill's file is at `tres-finance-plugin/skills/tres-upload-tx-header-validation/SKILL.md`. The plugin as a whole covers blockchain accounting workflows, ledger management and transaction analysis. This particular skill has a narrow job: it spells out the 17 header names, their order, and which one of them is optional.